SEP-2640, the Skills Extension for the Model Context Protocol (MCP), lists reference implementations in three official MCP SDKs. The Python SDK work is pull request python-sdk#3485, the C# SDK work is csharp-sdk#1856, and the Go SDK work is go-sdk#1238. The proposal, created 2026-04-23, describes serving Agent Skills (directories containing at least a `SKILL.md`) as MCP resources. Because the SEP is Final and kept as a historical record, this list does not reflect changes made after finalization.